**Reaching plugin files and checking inputs up front**

Scripts, templates, configuration and other resources that live inside a Claude Code plugin should be reached through one variable that expands to the plugin's absolute directory path, as in `${CLAUDE_PLUGIN_ROOT}/config.json`. Inputs should be examined early: that required arguments were given, that files exist and that arguments have valid formats. Both recommendations open the Best Practices Summary in `plugin-features-reference.md`, from the plugin-dev plugin's command-development skill in anthropics/claude-plugins-official, under "Use ${CLAUDE_PLUGIN_ROOT} for all plugin-internal paths" and "Validate inputs early".